**Config entries for the built-in toolset in the Claude SDKs**

In Claude Managed Agents (beta, header `managed-agents-2026-04-01`), the built-in tools are enabled with the toolset `agent_toolset_20260401`. Its `configs` array, spelled `Configs` in C# and Go, holds one entry for each tool whose settings you want to override.

*How entries are typed.* The SDKs model an entry as a union that has a member for every built-in tool, and the `type` field is the discriminator that tells the members apart. Where an SDK expects typed values instead of plain dictionaries or hashes, the elements of `configs` have the union as their type, and you construct each one from the member type belonging to its tool.

*What goes over the wire.* The typing has no effect on the JSON an entry serializes to. You can leave `type` out when building an entry, since the server works it out from `name`. For entries that set only `name`, `enabled`, and `permission_policy`, both of these forms are valid:

```json
{ "name": "web_fetch", "enabled": false }
```

```json
{ "name": "web_fetch", "type": "web_fetch", "enabled": false }
```

Responses are stricter than requests: every entry the server returns carries `type`.

*Extra settings on the web tools.* The `web_search` and `web_fetch` entries take more than an on/off switch. They also accept domain lists that govern which sites the tools can reach, a cap that limits how much content is fetched, and a search location that localizes search results. On Amazon Bedrock these two tools are not available.